A budget planner wants to tell two writers what their Claude caps will be once this month's automatic increases end. List Effective Spend Limits (`GET /v1/organizations/spend_limits/effective`), the beta Claude API endpoint for Claude Enterprise organizations only (not Claude Console), gives the answer in `auto_raise.reverts_to`, which states what reverting an automatic raise does. If the writer had a per-user limit before the raise, the revert restores that earlier amount, here $500 in USD cents:

```json
"reverts_to": {
  "amount": "50000",
  "type": "amount"
}
```

If the writer had no per-user limit for that period beforehand, `reverts_to` has type `inherited`. The revert then removes the raised limit, and any inherited limit applies again.